**Describing an image for readers who can't see it in Claude Docs**

A written description of a picture can be added in Claude Docs using only the keyboard. Arrow onto the image so it's selected, avoiding any typing at that point because it would replace the image. Cmd+F6 on Mac or Ctrl+F6 on Windows takes focus to the image's buttons, where the Left and Right arrows lead to "More actions." Open it with Return (Enter on Windows) and choose "Edit alt text." After writing the description, confirm with Return or abandon it with Escape.